No automatic trigger should fire from a community skill while that skill is switched off. Some community skills define such triggers, called hooks, in `hooks/hooks.json`. For a skill that ships that file, disabling includes renaming it in addition to the skill's `SKILL.md`:

```
shipped as:  hooks/hooks.json
renamed to:  hooks.json.disabled
```

The command that carries this out is `/disable`, which belongs to legal-builder-hub, the community skill discovery and installation plugin in Anthropic's claude-for-legal repository on GitHub.